The smallest valid custom skill for Claude is a directory with a single file in it. That file opens with YAML frontmatter carrying two pieces of required metadata, a name and a description. Extra metadata, instructions for Claude, reference files, executable scripts, and tools are all optional additions. The one mandatory file, which serves as the core of the skill, is called skill.md.